Every attempt to start a new conversation in a real-estate listing assistant suddenly returns a 400 error, though nobody has shipped code in weeks. The agent's main model is still supported, but the second model it consults passed its retirement date.

Claude Managed Agents (beta) returns a 400 error when a session is created with an agent version that uses a retired model. This applies whether the retired model is the agent's own or belongs to its advisor, the second model.

The developer updates the agent to replace the retired model, keeping the two models a valid pair. An update to a new agent model replaces the whole `model` value, so settings to keep, such as `effort`, `speed` or `inference_geo`, must be sent again. If the backend pins a version when creating sessions, that pin has to move to the new version.